**Q: I pasted several screenshots into Claude Code and the API rejected a couple for being too big. Do I lose all the images, and will the same ones cause trouble on my next message?**

Neither should happen in the case that Claude Code 2.1.333 (November 30, 2026) covered. That release improved recovery for when the API refuses images for their size and lists which ones it refused. Only the listed images are removed, so your other screenshots stay in the conversation. The removed images also stay removed on later turns.

Note the condition: the improvement applies when the refusal is about size and the API lists the images. Since the refused screenshots remain out, Claude won't have them in later turns.